A connector-backed artifact is a Claude Code page on claude.ai that calls an MCP connector when viewed. To create one, name the connector and the data in your prompt:

```text
Build a dashboard artifact of our open pull requests that pulls the live list through my GitHub connector when the page loads.
```

Use a connector from your claude.ai account. Local MCP servers configured in Claude Code, such as servers from `.mcp.json`, can supply data while Claude builds the page, but the published page can't call them. This needs Claude Code v2.1.209 or later on a Pro, Max, Ultra, Team, or Enterprise plan.